A student preparing for the bar exam and a student preparing for a course final need different tools in Anthropic's law-student plugin, found in the claude-for-legal GitHub repository. Bar prep is handled by bar-prep-questions and relies on a forecast model of its own. For a final in a particular class, the skill to use is `exam-forecast`, which states that it has no relevance to bar prep.